Older Claude API code may name models that Anthropic has since deprecated or retired. The deprecation announcement of January 21, 2025 covered Claude Sonnet 3, Claude 2.1 and Claude 2. An earlier retirement, which took place on November 6, 2024, applied to the Claude Instant and Claude 1 models.